**How does the vector DB decide which chunk is "closest"?**

In the retrieval-augmented generation (RAG) pipeline taught in Claude Academy's "Building with the Claude API" course, the vector database relies on cosine similarity. Treat each embedding, a list of numbers representing a piece of text, as a vector. Cosine similarity is the cosine of the angle between two such vectors.

The database applies this measure between the embedding of the user's query and the stored chunk embeddings. Values near 1 indicate high similarity, so in the course's example a chunk scoring 0.983 is returned ahead of one scoring 0.398.